Methods under `beta` for Claude API telemetry destinations (OTLP endpoints that receive OpenTelemetry spans) remain in upgraded Anthropic SDK and CLI versions, but they send no `anthropic-beta: telemetry-destinations-2026-08-11` header and so return only the new field names. To migrate, upgrade and move the calls out of `beta`. In the Python SDK, a call outside `beta` looks like this:

```python
client = anthropic.Anthropic()

destination = client.organization.telemetry_destinations.create(
    endpoint_url="https://gateway.example.com/otlp",
    headers={"authorization": "Bearer YOUR_OBSERVABILITY_API_KEY"},
    traces={"content_mode": "metadata_only"},
    workspaces={"type": "all"},
)
```